**Two required fields, both left blank in my Anthropic Go SDK request. One appears in the JSON and the other vanishes. What's the rule?**

The field's type decides. A required primitive such as `int64` or `string`, or a required `time.Time`, is tagged `api:"required"` without `omitzero`, so its zero value gets sent. Maps, slices, string enums and every struct other than `time.Time` carry the `omitzero` tag, so their zero value is left out even when the field is required.

`MessageNewParams` has one of each kind. An unset `MaxTokens` is sent as `0`, while an unset `Model`, being a string enum, disappears from the body. The SDK reports neither omission, because it doesn't check that required body or query fields were set.